**Side by side: async tools on Google Cloud and on Azure-hosted Microsoft Foundry**

With async tools, a Messages API application tells Claude that a slow custom tool is still running and sends the final result later. Google Cloud and Microsoft Foundry (hosted on Azure) sit at opposite ends of model coverage for the feature.

| Family | Claude Models on Google Cloud | Microsoft Foundry (hosted on Azure) |
| --- | --- | --- |
| Claude Haiku | 5.5 | 5.5 |
| Claude Sonnet | 5, 5.5, 5.6 | 5, 5.5, 5.6 |
| Claude Opus | 4.8, 5, 5.5, 5.6 | 4.8, 5, 5.5 |
| Claude Fable | 5, 5.1, 5.2 | None |
| Claude Mythos | 5, 5.1, 5.2 | None |
| Total | 14 | 7 |

The Google Cloud column holds for both the Anthropic managed and the Google managed offering, and it matches the lists for the Claude API and Microsoft Foundry (hosted on Anthropic). The Azure column is the shortest list of any platform.

Claude Sonnet 5.6 appears in both columns. It is also listed on the Claude API, Microsoft Foundry (hosted on Anthropic), Claude Platform on AWS and Amazon Bedrock (bedrock-runtime), and only Amazon Bedrock omits it. The other six Azure models are listed on every platform that offers async tools. On bedrock-runtime, support is limited to InvokeModel, excludes Converse and is absent from AWS GovCloud.

Model coverage is separate from data handling. Async tools are eligible for zero data retention (ZDR), with restrictions for Covered Models, and add no storage of their own unless a message thread is used. A message thread isn't ZDR eligible, and its retention covers the entire conversation, including running calls. Async tools are not eligible for HIPAA.